# Worked Example: Is the Target Rich or Cheap?

This example applies the comps-analysis skill from Anthropic's anthropics/financial-services repository to a hypothetical target company. All company and peer figures are invented for illustration.

**Formatting.** The target's gross margin appears as 60%, since the skill wants percentages shown as percentages rather than decimals such as 0.60. Header references are absolute, for example `$C$6`, which locks the header row. Conditional formatting highlights outliers automatically, and the skill suggests color-coding values more than 2 standard deviations out.

**Margin test.** The target shows a 60% gross margin, a 25% EBITDA margin and a 12% net margin. EBITDA means earnings before interest, taxes, depreciation and amortization. The required order is gross above EBITDA above net, which the skill describes as always true by definition, so the target passes.

**Multiple reasonableness.** With EV for enterprise value and LTM for last twelve months, the skill's formulas are:

```excel
EV/Revenue: =[Enterprise Value]/[LTM Revenue]
EV/EBITDA: =[Enterprise Value]/[LTM EBITDA]
P/E Ratio: =[Market Cap]/[Net Income]
```

The target comes out at 5x EV/Revenue, inside the typical 0.5-20x band, which varies widely by industry. Its 20x EV/EBITDA falls within 8-25x, a range the skill considers fairly consistent across industries. A P/E of 40x sits within 10-50x, a range that depends on growth rate.

**Quartiles.** Suppose peer EV/EBITDA is 12x at the 25th percentile, 15x at the median and 19x at the 75th percentile. In the skill's terms these mark "discount" territory, typical market valuation, and the level where "premium" companies trade. At 20x the target is just above the 75th percentile, so on this multiple it is trading rich relative to peers.